Stytch is listed as Available for the accepting role in MCP Enterprise-Managed Authorization, meaning the support is in a production release with no pre-release label. The work is done by Connected Apps in Stytch B2B projects. They take an ID-JAG (Identity Assertion JWT Authorization Grant) issued by an external workforce identity provider and exchange it for a Stytch access token through the JWT bearer grant.